**Q: I added `cache_control` to a fairly short prompt and Claude returned no error, so caching must be working. Correct?**

A clean response doesn't prove that. Prompt caching has a model-dependent minimum length, which is 4,096 tokens for Claude Haiku 4.5. Content under the minimum is simply processed without caching, and no error comes back to warn you.

Check the response's `usage` instead, and look at two fields: `cache_creation_input_tokens` and `cache_read_input_tokens`. When the content was too short, both are 0, meaning nothing was written to the cache and nothing was read from it. A message like "Hi there!" is far too short and will show this result even with `"cache_control": {"type": "ephemeral"}` written correctly on its text block.